The Claude Code Base Action README does not limit its advice about GitHub secrets to the Anthropic API key. It states that using secrets in place of hardcoded values "applies to all sensitive values including API keys, access tokens, and credentials." The same README adds a recommendation on token lifetime: always use short-lived tokens when possible. The action in question is the GitHub Action that runs Claude Code inside workflows.